`ANTHROPIC_API_KEY` has precedence over `ANTHROPIC_AUTH_TOKEN` if both variables are set for a Claude API client; some older SDK major versions send both headers instead. A stale key therefore leads to 401 `authentication_error` even though the token is valid. Unset whichever variable you do not intend to use. To authenticate with the token, remove the key:

```bash
unset ANTHROPIC_API_KEY
```